Before a protocol discusses treatments, it describes the condition itself: how it is defined and classified, its pathophysiology, how it progresses naturally, who gets it and how often, and what risk factors apply. Claude also reports the burden in mortality, morbidity, quality of life and economic cost, and how the disease is diagnosed through criteria, staging systems and biomarkers. In Anthropic's clinical-trial-protocol skill (repository anthropics/healthcare), this material forms the Disease/Condition Overview, the first subsection of the Background.